Before a loan committee meeting, an underwriter asks an AI assistant about a commercial property market and worries that the figures in the reply may be estimates. He needs to know where a number comes from before he puts it in a memo.

Trepp presents TreppMCP, its connector on the Claude marketplace, as an answer to that worry. According to Trepp, an AI using the connector responds with "sourced, institutional-grade facts and reasoning" rather than approximating. The reason Trepp gives lies in where the answers come from: they are grounded in datasets that Trepp independently sources and maintains. By Trepp's account, then, the underwriter who connects TreppMCP gets replies that rest on Trepp's own datasets in place of an approximation.